**I assumed that an update to an agent and an update to one of its sessions would show up as the same event in the Claude Compliance API. My parser keeps missing an ID, though. What am I getting wrong?**

They are two different activity types with two different ID fields. In the feed at `GET /v1/compliance/activities`, `platform_agent_updated` means that an agent was updated on the API platform, and it carries `agent_id`, for example "agent_01HX...". `platform_agent_session_updated` means that an agent session was updated on the API platform, and it carries `session_id`, for example "session_01HX...".

Branch on `type` before reading the ID:

```json
{"type": "platform_agent_updated", "agent_id": "agent_01HX..."}
```

```json
{"type": "platform_agent_session_updated", "session_id": "session_01HX..."}
```

Both snippets leave out the common fields, such as `actor` and `created_at`.